**`BetaAutoResumeInterceptor` (Anthropic Java SDK)**

`BetaAutoResumeInterceptor` is a client feature of the Anthropic Java SDK that resumes a turn that stops early. It was added in version 3.27.0, released on 2026-12-22, so earlier versions of the SDK do not include it. That release also extended the SDK's threads support with the ability to resume a turn from its token.